**Q: Our images are already hosted online. Do I really have to download and encode every one before Claude can see it? I was told encoding is the only way.**

Encoding is one of two options. The Claude API accepts an image in a message either as base64-encoded data or as a URL to the image. Base64 means converting the file's bytes into a text string and embedding that string in the message itself, which suits a file you have on disk. A URL points to where the image lives instead of embedding it. Since your images are already hosted, you can include them by URL rather than downloading and encoding each one.